A head of litigation receives case assessments scored to the decimal point and still cannot tell where to spend her budget. The civil element chart produced by the claim-chart skill, in the litigation-legal plugin of Anthropic's claude-for-legal GitHub repository, uses two short vocabularies instead.

Each element's strength is rated with one of four labels:

```
strong / moderate / weak / none
```

Each cell also carries a state:

```
supported / partial / disputed / gap / needs-discovery
```

The skill says to keep strength simple because "over-calibrated strength scores are noise," and it identifies `weak` and `none` as the rows that matter. Reading a chart, the head of litigation can go straight to those rows, then look at the state column to see whether the element is marked `disputed`, `gap` or `needs-discovery`.